**A short glossary of Inference hooks failure terms**

Inference hooks, available only to Claude Enterprise organizations, send governed requests to an AI security server, an HTTPS service that the organization runs and that answers each request with an allow or deny verdict. These terms describe what happens when no verdict arrives.

**Webhook failure.** An exchange that ends without a usable verdict. The server timed out, couldn't be reached, returned a status other than 200 (a redirect counts), or sent a body that was too large or couldn't be parsed. Anthropic never reads such a failure as a deny.

**Failure handling.** The organization's setting that decides the outcome after a webhook failure. The affected request or file is either blocked or allowed through uninspected.

**Circuit breaker.** The mechanism that reacts when webhook failures attributable to the server are sustained. After a trip, enforcement stops, Anthropic no longer contacts the server, and failure handling covers every request. One breaker serves prompt, tool call and file frames together, which means that a broken file path can take prompt and tool call checks down with it.

**`config-test`.** The `source.application` value on the synthetic prompt that **Test connection** sends. Anthropic uses the same prompt to probe a tripped server for recovery. It is signed like ordinary traffic and contains no user content. Every server has to answer it normally, including one built only for files. The test prompt from **Test connection** doesn't count toward the breaker.

**`inference_hooks_circuit_breaker_tripped`.** The activity written to the Activity Feed, once for each trip. No per-request Inference hooks activities are recorded while the breaker stays tripped, so this entry is all that the feed holds for that period.